**A 78% saving by isolating one lookup**

A combined bill of $0.3978, 78% below the unmanaged loop, was reported for a claims-processing agent in the Claude Cookbook cost optimization guide of August 9, 2026. The main Claude API loop never exceeded about 18K tokens of context, because the bulky precedents ledger was read elsewhere. A separate messages loop on Haiku absorbed it a single time, reaching about 117K input tokens, and passed back one line. That separate loop was the subagent, and the total covered both it and the orchestrator.